**Q: I want to build an AI notetaker that joins Zoom calls by itself. I was planning to use the Zoom Meeting SDK, since it has AI Companion controllers. That should work, right?**

No. The Zoom plugin for Claude, in the anthropics/knowledge-work-plugins repository, lists "No bot support" as a limitation in the AI Companion reference of its meeting-sdk skill. The stated reason is that the Meeting SDK is for human use only, which rules out both bots and AI notetakers. The AI Companion controllers, such as `InMeetingAICompanionController` on Android, let an app with an embedded meeting check AI Companion's status and available features. They don't change the restriction on bots. For bot or automated AI processing, the reference directs developers to RTMS, which it also names as the route to real-time transcript access.